**Getting a gene expression dataset into a conversation**

Before any analysis can begin, a CSV or TSV file of quantitative genomics data has to be attached to the chat. Dragging the file and dropping it into the chat box area accomplishes this. A researcher who prefers to browse for the file can instead click the (+) button, which sits in the chat bar. These are the two upload methods for giving Claude genomic data to analyze.